Each of Kofi's Claude Code shortcuts works when he runs it alone. He maintains an open-source plugin, though, and his shortcuts are meant to be used together and alongside the plugin's other parts. He is unsure how to test the combination.

The final level in the testing-strategies reference of the command-development skill (plugin-dev plugin, anthropics/claude-plugins-official) is Level 7, Integration Testing. For slash commands it checks that:

- commands work with other plugin components,
- commands interact correctly with each other,
- state management works across invocations,
- workflow commands execute in sequence.

The reference pairs these checks with three scenarios: a command with a hook, a sequence of commands that share a state file, and a command that uses MCP tools. Kofi picks the ones that match his plugin and runs them.